Custom fields, custom roles, links, and date fields can all be part of a ticket that Claude creates or updates in a live RT instance. Support for these four items covers both operations, ticket creation and ticket updates. It comes from the Claude marketplace plugin called RT (Request Tracker), an MCP server that talks to RT through the REST2 API.